# Troubleshooting: a `remote_tool_result` control block appears in a transcript

**Symptom.** Messages returned by the Compliance API for a remote session include a content block with `type: "control"` and `subtype: "remote_tool_result"`.

**What it means.** Despite its name, this block is not tool output. Its counterpart, `remote_tool_call`, records the server sending the user's computer a request to make a tool call, decline it, or say what became of it. `remote_tool_result` records the server refusing such a request. The other two subtypes, `permission_request` and `permission_response`, cover asking for permission to call a tool and answering.

**Find the cause in `code`.**

| `code` | Why the server refused |
|---|---|
| `no_approval` | It found no approval that matches. |
| `policy_refused` | A policy, setting or limit does not allow the request. |
| `trusted_device_required` | It did not confirm that the session is on a trusted device. |
| `unbound` | It did not confirm that the session has a linked computer. |
| `tool_host_no_live_grant`, `bind_surface`, `not_served` | It could not send the request by this route, and the session can have another. |
| `serving_disabled` | It was not sending requests at the time, or the request was canceled. |
| `invalid_request`, `unsupported_protocol` | It could not read the request. |

**Find the computer in `host`.** On both remote subtypes, `host` is the name of the computer that the call was for, as the session reported it. The value `unknown` appears on a `remote_tool_result` whose request named no computer.

**Compare arguments with `input_sha256`.** This field belongs to `remote_tool_call` blocks and holds a hexadecimal SHA-256 hash of the arguments sent. Equal arguments give equal hashes, but a request to say what became of a call may not have that call's arguments.

**Limit of the diagnosis.** A single call can have several events of both remote subtypes. None of them shows whether the computer ran the call.